**Q: Just checking: the tax-prep skill in Anthropic's small-business plugin gets things ready for my accountant, but it doesn't file anything or advise me. Is that right?**

That's right on both counts. The skill describes its output as prep material for a CPA and never as tax advice, and it states that nothing is filed, ever. To keep that framing visible, it tells Claude to open every deliverable with this line: "Prepared for review by your accountant — not tax advice." What you receive is a quarterly estimated-payment breakdown, a 1099-NEC candidate list, or both, for your accountant to review. A non-US business receives the closed-books packet instead.